**Am I right that I can put an approval step on Shippo actions that change something, separately from lookups?**

Yes. In the Shippo connector for Claude, read and write are separate tools, and that split is what allows state-changing actions to require approval. A state-changing action is one that alters something instead of only retrieving information. The tool names show the division: `shippo_read_execute_tool` is on the read side and `shippo_write_execute_tool` is on the write side. Note the exact wording in Shippo's Claude marketplace listing, which says such actions "can require approval." It describes what the separation makes possible.